**Q: I'm new to the Common Room plugin for Claude. Once it works out which accounts our rep activity is tied to, does it just hand me a report, or can I keep that list somewhere?**

You can keep it. The roi-attribution skill, part of Common Room's partner-built plugin in Anthropic's knowledge-work-plugins repository, links rep activity to Salesforce outcomes such as opportunities, pipeline and closed-won deals. Its last step, Step 6, tells Claude to offer to save the result as a Common Room segment of organizations. The offer is conditional: Claude makes it when the attribution produced a list worth acting on, not after every analysis. Saving isn't automatic either, because Claude asks you before creating the segment.